**Incident review: 400 errors after a client library swap**

*What happened.* A reporting job called Claude Opus 5.5 on the Messages API with this fragment in every request:

```json
{"thinking": {"type": "adaptive"}}
```

With the `"adaptive"` type, Claude determines whether to think and how much. The job was later rerouted through OpenAI SDK compatibility so that it could share a client with other code, and the thinking type was left as it was. From then on, each request came back with a 400 error.

*Cause.* OpenAI SDK compatibility rejects `"adaptive"` as a thinking type. The value was spelled correctly and Claude Opus 5.5 accepts it on the Messages API, so neither a typo nor the model choice was at fault. The endpoint had changed, and it has its own list of working values.

*A fix we dropped.* One engineer proposed rebuilding the job as an agent in Claude Managed Agents and pasting the fragment into the agent's definition. An agent has no `thinking` field, so the fragment would have had no place to go. Managed Agents makes the thinking decision itself: adaptive thinking in general, and on Claude 4.5 models extended thinking (thinking against a token budget) with a fixed budget that developers can't change.

*Resolution.* We moved the job back to the Messages API, where the fragment is valid for Claude Opus 5.5.

*Follow-up.* Our migration checklist now treats Messages API thinking settings as specific to that API. Before a workload moves, the owner checks whether the destination accepts the value, which OpenAI SDK compatibility doesn't for `"adaptive"`, and whether it offers the field at all, which a Managed Agents agent doesn't.